An advisor is a second model that the executor, the model doing the task, can consult, and configuring one does not guarantee it gets used. In Anthropic's Chartography chart-reading runs on Claude Managed Agents, Claude Opus 5.5 at `low` effort called its Claude Fable 5.1 advisor on just 1 of 300 tasks. Its three runs with the advisor configured scored 59, 63 and 63. Its three runs alone scored 70, 68 and 68.